**Decision Guide: Four Questions for Picking a Claude Model Class**

Anthropic's article "Claude models explained: choosing the best model for your use case" (July 24, 2026) does not sort Claude models by industry. No class is recommended for finance while another is recommended for science, because all Claude models are trained to excel in areas like coding, agentic tasks and knowledge work. The main difference is the difficulty of problem each class can reliably carry and the price and speed that come with that capability. Anthropic suggests four questions.

1. **How hard is the task?** A more capable class is appropriate when the work typically takes a lot of time, involves multiple steps or is previously unsolved.

2. **What are the latency needs?** When the model serves high-frequency customer-facing workloads, Anthropic says Sonnet is often the best choice. Sonnet is its versatile class for everyday tasks, balancing performance, cost and speed across the widest set of general-purpose uses, among them high-volume sub-agents in multi-agent orchestration setups.

3. **What are the access constraints?** Not every organization makes all model classes available to all roles. The Mythos class also comes as two packages of the same underlying model. Claude Mythos, intended for trusted organizations handling dual-use cybersecurity and biology work, is available only to organizations under Project Glasswing. Claude Fable adds safeguards that make the model safe for use by the general public. Both require limited data retention in order to be used safely.

4. **What are the unit economics?** Higher production volumes may be better suited to lower classes, particularly if evaluations show that those tasks are completed satisfactorily. Per-token prices differ by model, and price-per-task varies with a model's capabilities and effort level.